Sixty food trucks have connected a daily-specials writer to their own Claude organizations. Now the product is adding a sandboxed agent that will use each truck's short-lived credential, and the developer fears she must disconnect everyone and start over.

No disconnecting is needed. In Linked billing, a Claude Platform beta, customers who linked while **Offline access** was off haven't given the app a refresh token, the token that obtains new access tokens without asking them again. To collect one from each truck:

1. Turn on **Offline access** on the app's **Permissions** tab.
2. Send the customer through approval again with its existing user profile, asking for `billing:attribution offline_access`. Don't unlink it first.
3. Replace the stored connection ID with the new one that the code exchange returns.

Turning the setting on before anyone links spares customers this second approval.